**Self-test with answers: Workload Identity Federation from Google Cloud to the Claude API**

Workload Identity Federation (WIF) gives a Google Cloud workload a short-lived Claude API access token in return for its Google identity token.

**1. Apart from `match`, which fields does Anthropic's example Google Cloud federation rule set?**

Six. `name` is `"gcp-inference-worker"`, `issuer_id` is `"fdis_..."`, `target` is `{"type": "service_account", "service_account_id": "svac_..."}`, `workspace_id` is `"wrkspc_..."`, `oauth_scope` is `"workspace:developer"` and `token_lifetime_seconds` is `600`.

**2. A Go service and a Java service should let the Anthropic SDK run the exchange and refresh loop. What does each supply?**

Go uses `option.WithFederationTokenProvider()` and Java uses `IdentityTokenConfig`.

**3. Give the equivalent in the other five SDKs.**

Python has `identity_token_provider`, TypeScript has `identityTokenProvider`, C# has `IdentityTokenProvider`, PHP has `identityProvider` and Rust has `.identity_token()`. The TypeScript and C# names differ only in the first letter's case, and the PHP name omits "Token".

**4. Write the request that fetches an identity token from inside the workload.**

```bash
curl -sS -H "Metadata-Flavor: Google" \
  "http://metadata.google.internal/computeMetadata/v1/instance/service-accounts/default/identity?audience=https://api.anthropic.com&format=full"
```

**5. How is that token's payload made readable?**

Pipe the output to this filter, which takes the second dot-separated part, swaps `-` for `+` and `_` for `/`, decodes the base64 and parses the JSON:

```bash
jq -rR 'split(".")[1] | gsub("-";"+") | gsub("_";"/") | @base64d | fromjson'
```